**Q: The cleanup after our MCP tunnel compromise in Claude Enterprise is done. Can we unarchive the tunnel to get service back?**

Archiving is permanent, so restoring service means setting up a new tunnel. An Owner and the engineer who runs the tunnel stack do it together:

1. If a cluster or host could be compromised, rebuild or replace it.
2. Choose your files. Use new ones if the old tunnel's banner said "This is a beta tunnel." Otherwise, you can keep your Helm values or `.env` and update them for the new tunnel.
3. Follow the Helm setup or the Docker Compose setup, using new tokens and a new certificate authority (CA).

Finish by adding the connectors again, this time with new URLs.